**What a cma-sandboxes release contains**

The `cma-sandboxes` Helm chart lives in the anthropics/anthropic-cli repository under `sandboxes/kubernetes/chart`, where it serves as the chart for the repository's Kubernetes recipe. A Helm release is one installation of a chart, and for this chart the unit is narrow: one release places the sandboxes of a single environment in a single namespace.

The objects that a release creates fall into three groups. The first is the dispatcher, which consists of the `cma-dispatcher` Deployment, its Service and its RBAC (role-based access control) objects. The second describes the sandboxes themselves through a ServiceAccount, a SandboxTemplate and a SandboxWarmPool, all under the name `cma-sandbox`. The NetworkPolicies make up the third group.

These names never carry the release name as a prefix. Whatever the release is called, the Deployment is still `cma-dispatcher`. Three things depend on the fixed names: the defaults built into the dispatcher, the name on the certificate, and the URL that the fetch container uses.

Differences between kinds of cluster are gathered behind one value, `platform`. Setting it selects everything that varies from one kind of cluster to another, and the logic that makes the selection is in `templates/_helpers.tpl`. The test file `chart_test.go`, one directory above the chart, renders each platform. An operator who wants a starting point can look in the chart's `examples/` directory, which holds one worked values file for each platform.